**Finishing Claude concepts in Adobe's tools**

A marketer with an idea in Claude Design can make it into a personalized, on-brand email campaign or website, Adobe said, and the products it named for that job are Adobe Experience Manager and Adobe Journey Optimizer. Other pieces, such as flyers, presentations, and social posts, can begin as concepts in Claude and be completed in Adobe Express. Adobe calls the link used for that second path the Adobe for creativity connector.